**How shells react when the Claude Code installer download is HTML**

Sometimes the download behind a Claude Code install command is a web page rather than the script, and the shell tries to run it anyway. In Windows CMD, the dependable sign is HTML such as `<!DOCTYPE html>` in the output, since the message preceding it is translated into the system language; in English it reads `< was unexpected at this time.` In Bash or Zsh, the error cites the opening line of the page, `<!DOCTYPE html>`, and reads `` syntax error near unexpected token `<' ``.